Lift status at a ski resort is served to Claude by an MCP server, a server that answers Claude's tool calls. The resort's gateway can match callers by the pattern of their encrypted-connection handshake, and an administrator proposes recording the pattern seen on Anthropic's requests and admitting whatever matches it.

That pattern is a TLS fingerprint, expressed in formats such as JA3 or JA4, and it is the wrong way to identify requests from Anthropic. A software update on Anthropic's side can change the fingerprint at any time, and the gateway would then reject real tool calls.

Anthropic's outbound IP addresses are fixed and don't change without notice, so the gateway rule should allow `160.79.104.0/21` and `153.61.208.0/20`. Because all Anthropic customers share those ranges, the resort shouldn't make them its only access control.